Praxis AI tested different models for its virtual teaching assistants, and CEO David James Clarke IV reported the outcome this way: "Claude stood out for its ability to maintain context and provide nuanced, educational responses." The model that Praxis made its default was Claude 3.5 Sonnet. Anthropic's case study on Praxis adds that the ability to anonymize student information while delivering personalized support was crucial for maintaining academic integrity.